# Questions About Registries and Provenance for Local MCP Servers

**The server is on npm with many downloads. Is it safe to run on my machine?**
A listing endorses nothing. npm, PyPI, NuGet, Docker Hub, and ghcr.io will host almost anything, and neither popularity nor a good name shows that a Model Context Protocol (MCP) server package is safe or current.

**What about a curated MCP catalog?**
Curation lowers the risk, but such catalogs call their own vetting best-effort. They do not become accountable for what you choose to run.

**What can I check myself?**
Begin with the publisher. You should be able to connect the package to a source repository and to an actual maintainer or organization, and the repository should show recent activity that looks plausible.

**Why do signatures, attestations, and SBOMs matter?**
An SBOM is a software bill of materials. Together with signed artifacts and build attestations, it forms the provenance metadata that lets you verify who built an artifact and what went into it. Suppose a vulnerability is announced in an MCP SDK: the metadata tells you which SDK and version your server uses. Artifacts that carry it are preferable to those that do not.

**Is seeing a signature enough?**
The stronger practice is to verify it, for example with Sigstore tooling or the registry's attestation verification. You can likewise produce your own SBOM from the artifact with a tool such as Syft or Trivy, so that you are not depending on the published one. Some registries and runtimes can check signatures at each launch as well as at install.

**Does verified provenance prove good behavior?**
No. It tells you whom you are trusting, and it does not establish that the trust is warranted.